# How to look up an RBAC Role with the Anthropic Terraform provider

The Anthropic Terraform provider manages an Anthropic organization and its Claude Managed Agents resources as code. It is in public beta, so breaking changes may require updates to a configuration. Its `anthropic_rbac_role` data source reads a single RBAC (role-based access control) Role.

**Step 1: Install the provider.** Running `terraform init` installs it from the Terraform Registry for any configuration that uses `source = "anthropics/anthropic"`, which is its only official address.

**Step 2: Declare the lookup.** One argument is required: `rbac_role_id`, a String holding the ID of the RBAC Role. In this example the ID arrives through an input variable.

```hcl
variable "rbac_role_id" {
  type = string
}

data "anthropic_rbac_role" "example" {
  rbac_role_id = var.rbac_role_id
}
```

**Step 3: Read the results.** Five read-only attributes describe the role: `id`, `display_name`, `source`, `created_at` and `updated_at`. The outputs below expose two of them.

```hcl
output "role_id" {
  value = data.anthropic_rbac_role.example.id
}

output "role_name" {
  value = data.anthropic_rbac_role.example.display_name
}
```

**Step 4: Store the ID rather than the name.** The `display_name` attribute gives the name of the RBAC Role. When the role is built-in, that value is Anthropic's name for the access that the role grants, and Anthropic may change it. Of the two outputs above, `role_id` is therefore the one to keep as a lasting reference to the role, while `role_name` shows what the role is currently called.